**Questions and Answers: How Cogent Chose a Model for Vulnerability Investigation**

*What did Cogent test?*
Cogent, a cybersecurity startup that builds agents to fix vulnerabilities, evaluated multiple model providers using its own internal security-focused benchmarks. The Cogent case study on claude.com reports that the decisive factor was performance on complex, multi-step agentic workflows.

*Why do multi-step workflows matter for this task?*
An investigating agent has to follow a chain of evidence across disparate systems without losing the thread. The case study lays out the chain: a vulnerability surfaces in a scanner, which points to a specific software version. That version maps to a set of assets, and those assets have varying levels of exposure depending on compensating controls.

*What did Cogent observe?*
In workflows involving 10-15 sequential tool calls, Claude maintained coherence and instruction-following where alternatives lost context. This finding comes from Cogent's own evaluation.

*Which models went into production?*
Cogent chose Claude Opus and Haiku models, which the case study names without version numbers. It ties the choice to enterprise security environments, where incomplete reasoning has real consequences.

*How did Cogent summarize the comparison?*
Anirudh Ravula, Cogent's Head of AI, said: "Claude consistently performed best on complex, agentic workflows, especially multi-step investigations requiring policy adherence and sustained reasoning across multiple tools."